Work that you assign yourself, and that should run with your own GitHub access and connectors, suits a Claude Code project, a public beta feature on Pro, Max, Ultra, Team, and Enterprise plans. A team may instead want any member of a Slack channel to hand Claude tasks, with the whole channel watching and steering, through connections that an admin configured for that channel. That arrangement is Claude Tag, offered on Team and Enterprise plans.